The browser use tool on Claude Platform, which lets Claude operate a browser that your application runs, is the one to choose in two situations. The first is a task that stays inside webpages and involves acting on them. The second is a task whose pages build their content with JavaScript. Either condition is reason to pick browser use.